When a React Native app fails to join a Zoom Video SDK session, the configuration passed to the join deserves a field-by-field review, names included. Field naming can differ by version, so an app may use `username` where its version expects `userName`, or the reverse. This check comes from the "Common Issues" troubleshooting guide that the Zoom plugin for Claude ships in its video-sdk skill, in the GitHub repository anthropics/knowledge-work-plugins.